When an "I" or a "you" appears in the text that introduces an Agent Skill, Claude may have trouble discovering that Skill. The cause is placement: the text is injected into the system prompt, and a point of view that is not consistent there can interfere with discovery. A draft reading "You can use this to process Excel files" or "I can help you process Excel files" should be rewritten as "Processes Excel files and generates reports". This third-person rule always applies to the `description` field in `SKILL.md`.